A stray backup, snapshot, copy or commit of MCP Inspector v2's secrets file is the threat that supplying a key addresses, on two conditions: the key has high entropy, and it did not escape along with the file. Several parties stay unaffected: whoever can read the key, same-user code, and root or the `docker` group, who can reach the file, the key or decrypted values in process memory. The mechanism is AES-256-GCM, using scrypt and a per-write random salt to stretch the key.